Two Fable models (Claude Fable 5.1 and 5.2), two Opus models (Claude Opus 5.5 and 5.6), two Sonnet models (Claude Sonnet 5.5 and 5.6), and Claude Haiku 5.5 add up to seven. These seven can use compaction with preserved thinking, the beta where thinking in turns kept after an API-written summary can remain valid, through the Messages API on Claude Platform on AWS.